The DrugBank plugin for Claude can benchmark safety across a drug class. Its Claude marketplace listing names five things it compares among drugs in the class: mechanisms, approval status, safety profiles, drug-drug interactions and categorized trial stop reasons. The comparison uses data from DrugBank's Biopharma OS, so an active Biopharma OS account is needed to run it.